The **Generate token** button in the Claude Code web UI creates the bearer token that authorizes HTTP calls to a Claude Code routine through the experimental routine fire endpoint. To reach it, open the routine for editing, find **Select a trigger**, click **Add another trigger**, and choose **API**. The button appears in the modal window. The token is displayed a single time and cannot be retrieved later.